**Q: I'm preparing Bitcoin, Solana, Tron and Tezos wallets for Tres. What address formats will the wallet upload skill accept?**

The `tres-wallets-upload` skill in the TRES Finance plugin for Claude Code has a format rule for each of those four networks. A BITCOIN address can be P2PKH (`1...`), P2SH (`3...`) or Bech32 (`bc1...`), and must be 25–62 characters long. A SOLANA address is Base58 with 32–44 characters. SOLANA, TRON and TEZOS each have a regex:

```
SOLANA: ^[1-9A-HJ-NP-Za-km-z]{32,44}$
TRON:   ^T[1-9A-HJ-NP-Za-km-z]{33}$
TEZOS:  ^tz[123][1-9A-HJ-NP-Za-km-z]{33}$
```

A TRON address is thus `T` followed by 33 characters, and a TEZOS address is `tz1`, `tz2` or `tz3` followed by 33 characters. These checks are for on-chain wallets and are skipped for exchanges.